**`zoom` isn't being called: what to change**

`zoom` is the computer use action on the Claude API that returns one region of the display at full resolution. Models using `computer_toolset_20260801`, Claude Opus 5.5 among them, call it when asked about small text or particular UI elements that aren't legible at the screenshot's default resolution. If the call doesn't come when you expect it, narrow the request. Name one region or element, such as the title of the second tab or the label on a certain button, and avoid asking about the screen as a whole.